A birdwatching companion looks up species through tools, accepts photos, and offers a toggle for harder identifications. Reuse of its long prompt works until someone attaches a first photo or flips the toggle, and then usage shows content being stored again.

Prompt caching on the Claude Messages API works alongside tool use, vision and thinking, but certain changes between requests break the cache:

- Changing whether there are images in the prompt.
- Modifying tool use settings.
- Switching thinking modes, or changing the budget in extended mode. This invalidates cached message prefixes and can invalidate cached system prompts and tools too, because the thinking configuration is rendered into the prompt.
- Changing the `output_config.effort` value, which can have the same effect.

The developer can hold tool, thinking and effort settings steady through a conversation, expect a new write when the first image appears, and watch `cache_creation_input_tokens` to confirm.